Enterprise-managed authorization, Claude's way of centrally authorizing Model Context Protocol (MCP) connectors, works across three groups. Identity providers govern access. MCP providers support the standard. Claude customers deploy managed connections across their teams. Anthropic described the feature as built with this ecosystem when it announced it on June 18, 2026.